Work with AI has a setup step, a repeated back-and-forth with the model, and a closing step. Claude Academy's AI Fluency for Small Businesses course covers these stages with four skills. Setting the stage belongs to Delegation. The repeated cycle of prompting and judging belongs to Description and Discernment, known together as the Description-Discernment loop. Closing the work belongs to Diligence. The course refers to the opening and closing skills, Delegation and Diligence, as the outer loop.